**I assumed compaction fires once per conversation, but my Claude API history now has three `compaction` blocks. Is that a bug, and which one counts?**

That is expected. Threshold compaction, the beta Messages API feature enabled with the `compact-2026-01-12` header and a `compact_20260112` edit, summarizes context when input tokens reach the trigger (150,000 by default). A conversation that runs long enough can be compacted several times, and each compaction returns a block.

The final one is the block that counts. It represents the current state of the prompt, and its summary takes the place of everything ahead of it. In your history, the third block therefore stands in for the earlier content, including the first two blocks.